Andy Fang of DoorDash described a changed handoff between engineers and designers on "Office Hours with Boris Cherny." Historically, he said, an engineer had to spend a lot of time getting a design pixel perfect. He called it really powerful when engineers instead bring a feature to a workable state and pass it to a designer who can finish it to pixel perfect self-sufficiently. Fang added that DoorDash has generally found more self-sufficient teams and individuals move faster.